It is easy to assume that a per-session tool list gets appended to the tools an agent already has. Claude Managed Agents (beta) does the opposite and treats the supplied list as complete. If an agent defines three tools and the session request sends only a fourth, the session starts with the fourth alone; sending all four gives it all four. Full replacement is the rule for every value set in an `agent_with_overrides` object, whether the field is `tools` or another overridable field such as `model`.